`AnthropicVertex`, `AnthropicBedrockMantle`, `AnthropicBedrock`, `AnthropicAWS`, `AnthropicGoogleCloud` and `AnthropicFoundry` are the six platform client classes of the Anthropic Python SDK. All of them ship in the base `anthropic` package and are imported from it. Five need extra dependencies, installed with a pip extra such as `anthropic[bedrock]`. `AnthropicFoundry`, the client for Microsoft Foundry, needs none.

```python
from anthropic import AnthropicFoundry
```